The help desk at an engineering consultancy is getting tickets about an approval dialog in the desktop app. The Microsoft Foundry settings came from the company's own server, and staff ask why they must approve them.

This is the consent rule in Claude Desktop on 3P, which is Claude Desktop configured for a third-party inference provider. It covers four Foundry keys: `inferenceFoundryResource`, `inferenceFoundryBaseUrl`, `inferenceFoundryTenantId` and `inferenceFoundryClientId`. When a bootstrap server (a server that delivers configuration values to the app) supplies one of them, the value applies only after the user approves it. The exception is when machine-scoped device management set that server's address. The `trustBootstrapDelivery` key overrides this default.

The administrators can also avoid the dialog by setting these keys in an MDM profile, the local configuration file or the Enterprise Admin Console, since values from those places need no approval.